**What "Connection failed" means for a customer-managed key**

Seeing **Connection failed** in the Claude Console means your customer-managed encryption key (CMEK) did not pass Anthropic's key check. That check is not unique to the Console's **Verify** button. Clicking **Add** on claude.ai runs it too, and so does calling validate through the Admin API. Because all three are identical, troubleshooting follows your key provider (AWS KMS, Google Cloud KMS, or Azure Key Vault) rather than the interface you used.